**Trying a different model family for telescope planning**

An amateur astronomy app plans observing nights with packaged instructions and a script that ranks targets. It runs on `claude-opus-5`, and the developer wants to experiment with a Fable or Mythos model without unpacking everything into a prompt.

The package is an Agent Skill, a directory of instructions, metadata and optional resources such as scripts. Seven models across those two families support Agent Skills.

The supported Fable models are `claude-fable-5-2`, `claude-fable-5-1` and `claude-fable-5`. The supported Mythos models are `claude-mythos-5-2`, `claude-mythos-5-1`, `claude-mythos-5` and `claude-mythos-preview`.

Any of these can serve as the experiment's model while the planning knowledge stays in its Skill. On the Messages API, the request still lists the Skill's `type` and `skill_id` in `container.skills` and includes the code execution tool, whose container the Skill runs in.